Priya, the only in-house lawyer at a furniture maker, has to tell six employees to keep their files after a supplier threatened suit, and she wonders how much of the dispute to spell out.

The `/legal-hold` skill in Anthropic's claude-for-legal litigation-legal plugin drafts that notice. If no house template is configured in the plugin's CLAUDE.md, it uses a default headed:

```
[PRIVILEGED & CONFIDENTIAL — ATTORNEY-CLIENT COMMUNICATION]
```

The dispute or investigation gets a one-sentence description that avoids prejudicial detail. After "EFFECTIVE IMMEDIATELY, you must preserve:" comes a numbered list of scope items. Because the notice goes out to custodians, the people likely to hold relevant material, the skill uses this attorney-client marking and omits the attorney work product header. Priya still needs to confirm the correct marking for her jurisdiction and matter.